An array `outputSchema` uses `"type": "array"` together with `items` to describe a tool that returns a list. Version 2026-07-28 of the Model Context Protocol (MCP) allows it, and the result's `structuredContent` is then a JSON array. An example `list_users` tool declares this schema, and a valid result follows it:

```json
"outputSchema": {
  "type": "array",
  "items": {
    "type": "object",
    "properties": {
      "id": { "type": "string" },
      "name": { "type": "string" },
      "email": { "type": "string" }
    },
    "required": ["id", "name", "email"]
  }
}
```

```json
"structuredContent": [
  { "id": "1", "name": "Alice", "email": "alice@example.com" },
  { "id": "2", "name": "Bob", "email": "bob@example.com" }
]
```